Eight weeks was the time a leading global professional services firm needed to reach production with an AI platform, and the rollout covered multiple practice areas. The platform was Athena Intelligence, on which Claude powers the vast majority of autonomous work. This figure appears in the customer case study that Anthropic published on Athena, which leaves the firm unnamed.